**Q: Would reading `settings.enabled` for each channel give me an accurate "where is Claude active in Slack" report?**

Not from a default read. Get Slack Channel in the Claude Tag API (beta, Claude Enterprise organizations only) returns just the channel's stored values unless you pass `include_inherited`. Any setting that the channel inherits shows up as `null` in the JSON. This Python call reads stored values only:

```python
client = anthropic.Anthropic()

channel = client.beta.organization.claude_tag.slack_channels.retrieve(
    "slch_011CZkZmRt4vNq8sHbYw2KdX"
)

print(channel.settings.enabled)
```

A null result here means that the value is inherited, which doesn't tell you whether Claude is on or off. Base the report on a read of what applies in each channel, not on the stored `enabled` value.